**Version 0.3.311 and the Node.js minimum**

Version 0.3.311 of the Claude Agent SDK for TypeScript changed the minimum supported Node.js version. The minimum had been 18.0.0, and this release raised it to 18.14.0. Node.js releases from 18.0.0 up to, but not including, 18.14.0 met the earlier minimum and fell below the new one.